# A DSAR from receipt to response: the order of events

This timeline follows a Data Subject Access Request (DSAR) through the dsar-response skill in the privacy-legal plugin of Anthropic's claude-for-legal repository.

**On receipt.** The request is pasted into the command, and Claude classifies which right is being invoked.

```
/privacy-legal:dsar-response
[paste the request email]
```

**In the first few days.** An acknowledgment goes out as a letter of its own. Most regimes, the skill says, expect or require one apart from the full answer, so a single letter held back until the 45-day deadline is not acceptable. If the requester's identity cannot be verified, Claude drafts a reply that asks for a verification step and explains that personal data cannot be provided for an unverified request. The skill allows that this arguably pauses the clock, yet it wants the reply sent within a few days, "not on day 29."

**During the search (Step 3).** Claude walks the systems list in the practice CLAUDE.md, the team's configuration file, noting for each system whether it was queried, whether data was found and what it was. The skill's table has eight rows: production database; analytics (e.g., Mixpanel, Amplitude); support tickets (e.g., Zendesk); CRM (e.g., Salesforce, HubSpot); email marketing (e.g., Marketo); logs; backups, which are usually exempt from deletion; and third-party processors, which may need to be notified for a deletion.

**After the search (Step 4).** Exemptions, the legal grounds for withholding or retaining items, are analyzed.

**By the deadline (Step 5b).** The substantive letter delivers the disclosure, the deletion confirmation or the portability export. Its due date is the statutory deadline, or the internal SLA where that is earlier. It cannot go out until identity verification, data location and exemption analysis are finished.